Late on a Friday, Tomás asked Claude Code to restructure the billing module of his bike-rental app. Usually he follows up with "now run the tests" or reads the changes himself, but that evening he forgot, and a bug was merged. He has since decided to automate some routine work and wonders where to begin.

The recommended first thing to build is a verification skill. A skill in Claude Code is a folder containing a `SKILL.md` file with a description that triggers it and a procedure to follow. Without a verification skill, checking Claude's work depends on Tomás remembering to request tests or to read the diff, and a single skipped check lets bad code slip through. The verification skill removes that dependency on memory, which is why it comes ahead of other skills.